**When an agent removes a memory file in my self-hosted sandbox, is it removed from the real store too? I'd like a say in that. We use Claude Managed Agents.**

By default yes, though not instantly. The delete-propagation option on `EnvironmentWorker`, the SDK worker that syncs memory stores, governs it. Its name is `memory_sync_deletions` in Python, `memorySyncDeletions` in TypeScript and `MemorySyncDeletions` in Go. There are three modes:

- `"enabled"` is the default. The file is deleted from the store after a later sync confirms that it is still gone.
- `"log_only"` records what would have been deleted and leaves the store alone.
- `"disabled"` means the worker never deletes from the store.

Only deletions are affected. Uploads of changed files and downloads of remote changes proceed in every mode.